**Watching a seating chart change while you talk**

Rosa builds a tool for wedding planners. Her users ask Claude to move guests between tables, then scroll up and down the chat to find the latest chart. She wants the chart to stay put while the conversation continues.

Her tool is an MCP App, an interactive interface that appears within Claude's conversation, and the side panel is the placement that fits. On web and desktop, the side panel keeps the app open beside the conversation, so a planner can keep chatting and watch the chart update.

Rosa can't count on the panel everywhere, because it isn't available in every organization or conversation. Where it's missing, a fullscreen request from a click or key press in her app opens it full screen, if Claude offers that mode.